Deniz builds tools for a freight broker. His agent's conversations grew so long that he wrote his own loop: count tokens, ask Claude for a recap, delete the old messages, paste the recap back in. He would rather not maintain it.

The Anthropic Python SDK (0.74.1 or later, Python 3.11 or higher) does this sequence itself through automatic context compaction, set with the `compaction_control` parameter. Once token usage passes the configured threshold, the SDK injects a summary prompt as a user turn. Claude writes a summary inside `<summary></summary>` tags, which guide the model and are not parsed. The SDK then clears the conversation history and resumes the task with only that summary, as a Claude Cookbook tutorial showed on November 24, 2025.

If Deniz runs Opus 4.6, server-side compaction is the recommended route, since it needs no SDK-level configuration.